**Q: Putting together an onboarding wiki for our PHP devs who'll work with Claude. What are the official links for the SDK?**

Two URLs cover the code and the package. The source code of the Anthropic PHP SDK is in the GitHub repository at `https://github.com/anthropics/anthropic-sdk-php`. The package listing is on Packagist at `https://packagist.org/packages/anthropic-ai/sdk`.

Copy both exactly, because the names differ: GitHub uses `anthropics/anthropic-sdk-php`, while Packagist uses `anthropic-ai/sdk`. The Packagist name is the one that goes in the install command, shown here with Guzzle, the recommended HTTP client:

```bash
composer require "anthropic-ai/sdk" "guzzlehttp/guzzle:^7"
```